The team behind a language-tutoring app keeps its model name in a config file and adds the same quicker-output setting to every call. After someone swaps the model, requests that worked yesterday start failing.

The setting is Claude's fast mode, turned on in the Messages API with `speed: "fast"`, and it works only on certain models. With a supported model such as Claude Opus 5.5 on the Claude API, a request that runs at fast speed comes back with `usage.speed` equal to `"fast"`. Sent to a model without fast mode support, the request returns an error. Claude Opus 4.6 with the `fast-mode-2026-02-01` beta header is a special case that can run at standard speed instead. The fix is to tie the `speed` parameter to the model choice, sending it only for models that support fast mode on the platform in use.